**Anatomy of an agent file: the Docker self-hosted sandbox demo**

The anthropics/claude-quickstarts repository contains a demo, under `managed-agents/self-hosted-sandboxes/docker`, that runs managed-agent sessions on hardware the user controls, with one Docker container per session. Its agent is defined in a single Markdown file, `agents/sandbox-demo.md`. The file opens with YAML frontmatter, the block of settings between two `---` lines. With its comments removed, it reads:

```yaml
---
name: Self-hosted sandbox demo
description: A general assistant whose tools run in a Docker container you host
model: claude-opus-5-5
metadata:
  anthropic_quickstart: self-hosted-sandboxes/docker
  anthropic_cookbook: claude-quickstarts/self-hosted-sandboxes
tools:
  - type: agent_toolset_20260401
---
```

The first three keys establish the agent's identity. It is called "Self-hosted sandbox demo", it is described as "A general assistant whose tools run in a Docker container you host", and it runs on the model `claude-opus-5-5`.

Two entries sit under `metadata`, and the file's comments mark both as safe to remove. The key `anthropic_quickstart` names the example within the quickstart, here `self-hosted-sandboxes/docker`. The key `anthropic_cookbook`, set to `claude-quickstarts/self-hosted-sandboxes`, tells Anthropic which quickstart the agent came from.

The file becomes a live agent through `ant apply`, a command of the `ant` CLI. That command treats the two parts of the file differently: the frontmatter is sent as the agent's configuration, while the prose beneath it is sent as the system prompt. Afterwards `ant apply` writes the agent's ID and version into `claude-lock.json`.